**Troubleshooting failed calls to the Claude Enterprise Spend Limits API**

*Symptom: a 400 response saying "cursor does not match current query parameters".*

Two list endpoints use cursor pagination: `GET /v1/organizations/spend_limits/effective` and `GET /v1/organizations/spend_limit_increase_requests`. A cursor is tied to the filters in force when it was issued. The error appears when you send an old cursor after changing `user_ids[]`, `period[]`, `status[]` or `actor_ids[]`. Discard the cursor and begin again from the first page with the new filters, then hold those filters fixed for the whole sequence.

*Symptom: 429 Too Many Requests, although each job makes few calls.*

The rate limit is 60 requests per minute for the organization, and all eight endpoints draw on that one allowance. A job listing effective limits and another job approving increase requests therefore count against the same 60. Add up the traffic across every endpoint and keep the total within the limit.

*Check: how list filters are written.*

List parameters use bracket notation. Repeat the parameter name, followed by `[]`, once per value:

```text
user_ids[]=user_01AbCdEfGh&user_ids[]=user_01JkLmNoPq
```

*Check: the version header.*

Each request has to include `anthropic-version`. The SDKs and the `ant` CLI add it automatically. In cURL, send it yourself alongside the Enterprise Admin API key in `x-api-key`.

*When you need help.*

Errors from this API use the standard Claude API error shape. Copy the `request_id` out of the response body and quote it when you contact support. Remember too that the API serves Claude Enterprise organizations only and is unavailable to Claude Platform (Claude Console) organizations.